A clinic case that ends with the semester has no incoming student to receive it. In the legal-clinic plugin of Anthropic's claude-for-legal repository, such a case should receive a last status memo for the file, written for the `internal` audience with `/legal-clinic:status internal` (the status skill's audiences are `client | internal | court`), and should then be marked closed in the handoff document. Closing is outside the job of `/semester-handoff`, which serves cases moving on to the next cohort.